**Catching specific Claude API errors in Java**

*Right now I wrap every call in `catch (Exception e)` and inspect the message text, because I thought the Anthropic Java SDK only threw generic exceptions. Is there a cleaner way to tell a rate limit from a missing resource?*

There is: the SDK defines typed exceptions, and they are collected in the package `com.anthropic.errors`. Among them are `AnthropicServiceException`, `RateLimitException` and `NotFoundException`, and the package contains others besides these three.

```java
import com.anthropic.errors.AnthropicServiceException;
import com.anthropic.errors.NotFoundException;
import com.anthropic.errors.RateLimitException;
```

With these imported, your handlers can branch on the exception class instead of parsing text. For your two cases, write one `catch` clause for `RateLimitException` and another for `NotFoundException`.